**`TUNNEL_ID` and where the federation rule is made**

`TUNNEL_ID` decides whether the MCP tunnel setup component creates a tunnel or attaches to one, in a programmatic-access install on Claude Platform (research preview).

- Unset: the setup component creates the tunnel. Make the federation rule directly on the Claude Console's Workload identity page, `platform.claude.com/keys/workload-identity`.
- Set: the component attaches to that tunnel. Create it in the Console with **Set up programmatic access** turned on, then export its ID.

```bash
export TUNNEL_ID=tnl_...
```

Either way, record the federation rule ID (`fdrl_...`) and the organization ID.